Reviewing proposals from crisis services, a foundation program officer keeps meeting the same tension: each dollar spent on software seems to be a dollar taken from the people who answer calls. He wants to hear how one such organization thinks about the trade.

William Bondurant, CTO of RAINN (the Rape, Abuse & Incest National Network), addressed it in a Q&A with Anthropic. He said a messaging integration like Signal used to be months of engineering work, and that with Claude Code RAINN's small team can stand one up in a fraction of the time. He drew two consequences. The faster a channel is built, the sooner survivors have one more safe way to reach a support specialist. And when RAINN doesn't have to spend on building a channel by hand, that funding can go to supporting its victim services. For Bondurant, "the efficiency matters as much as the reach."